The Figma plugin for Claude Code, which connects Claude Code directly to Figma design files, works in two environments. One is Figma's cloud server and the other is the Figma desktop app. Its listing in the Claude plugin marketplace on claude.com states that the plugin works with both of them.